# Checklist: decisions to make before creating a Claude Managed Agents session

Some session settings in Claude Managed Agents can be supplied only in the create call. Working through this list first avoids having to start over.

- [ ] **Agent and environment.** Pass `agent` as an id string, a pinned object or an overrides object, and name the `environment_id`. `title` and `vault_ids[]` are also create fields.
- [ ] **Start mode.** The two-step route creates the session, which provisions the sandbox and leaves it `idle`, and then sends an event. The one-call route passes `initial_events[]`, as many as 50 `user.message` / `user.define_outcome` events, and yields a session that is already `running`.
- [ ] **Memory stores.** A `memory_store` entry in `resources[]` attaches at creation only.
- [ ] **Repository.** A `github_repository` resource has the same restriction. Its token can be rotated later, but switching to another repository takes a new session.
- [ ] **Files.** These can wait, because `file` resources may be added or removed while the session runs.
- [ ] **Spend cap.** The optional `budget` is set at session create only:

```
budget: {"type":"limit","max_list_cost":{"amount":"2500","currency":"USD"}}
```

The `amount` string is in whole US cents, making this cap $25.00, and no currency other than `USD` is accepted. When choosing the figure, remember that spend is measured at public list cost for tokens, web searches and running time, which is not your contracted price. The check runs between model requests, so the request in flight can carry the total past the cap.